# Code review: a Homebrew onboarding snippet for Claude Code

A teammate proposed this snippet for developers who install Claude Code with Homebrew:

```bash
# Installs the newest Claude Code; it keeps itself updated
brew install --cask claude-code

# To force an update:
brew upgrade claude-code@latest
```

**Comment 1: this cask is not the newest release.** The install line is valid, but `claude-code` tracks the stable channel, which usually runs about a week behind and skips any release with a major regression. Getting versions the moment they ship is the job of the other cask, `claude-code@latest`, which tracks the latest channel. Stable is a reasonable pick for the team, so keep the command and correct the comment.

**Comment 2: it does not update itself.** Homebrew installations of Claude Code have no auto-update. Background updates belong to the native install. Left alone, a Homebrew copy misses new features and security fixes until someone upgrades it.

**Comment 3: the upgrade line names the wrong cask.** The upgrade command has to match the cask that was installed. After installing `claude-code`, the correct command is `brew upgrade claude-code`. The `@latest` form is for people who installed `claude-code@latest`.

**Comment 4: show how to begin.** New users should be told to open a terminal in their project and run `claude`, which starts an interactive session there.

Revised version:

```bash
# Stable channel; Homebrew installs do not auto-update
brew install --cask claude-code

# Get the latest features and security fixes
brew upgrade claude-code

# From the project directory, start a session
claude
```